A knitting app made Claude Fable 5 call `save_pattern` on demand, and separately made it call a dummy function just to get well-formed stitch charts. Claude Fable 5.2 returns a 400 error for forced `tool_choice`, so both need a new form.

For `save_pattern`, leave `tool_choice` at `auto`, name the tool in the instruction, and set `strict: true` on the tool. That is strict tool use, which makes the call match the schema. For the dummy function, whose only purpose was schema-valid JSON, use JSON outputs.

One exception applies. In an organization with customer-managed encryption keys, neither strict tool use nor JSON outputs is available on Claude Fable 5.2 or Claude Mythos 5.2. Such an organization keeps `auto` and the instruction, leaves out `strict: true` and `output_config.format`, and validates the tool input or output in its own code.